`Content` on `anthropic.BetaManagedAgentsUserMessageEventParams` holds the body of a user message for a Claude Managed Agents (beta) session in the Anthropic Go SDK. Its type is a slice of `anthropic.BetaManagedAgentsUserMessageEventParamsContentUnion`. For text, an element sets `OfText` to a pointer to `anthropic.BetaManagedAgentsTextBlockParam`, and that struct's `Text` field accepts a plain Go string with no `anthropic.String` wrapper.

```go
msg := &anthropic.BetaManagedAgentsUserMessageEventParams{
    Content: []anthropic.BetaManagedAgentsUserMessageEventParamsContentUnion{{
        OfText: &anthropic.BetaManagedAgentsTextBlockParam{
            Text: "Review the auth module",
        },
    }},
}
```